An advertiser may want to shift Amazon Ads budget allocations without going beyond the total that has been approved. One skill in the Claude marketplace plugin Amazon Ads Optimizer – Automations.app is described as diagnosing campaign pacing (how quickly campaigns use their budgets) and proposing allocation changes inside that approved total. The name of the skill is `amazon-ads-budget-pacing`.